`thinking={"type": "adaptive", "display": "summarized"}` is the argument to `client.messages.create` in the Anthropic Python SDK that makes interleaved thinking readable. Interleaved thinking is Claude's reasoning between tool calls. With the argument set, read the thinking blocks in each response of the tool loop. A response that follows a returned tool result can begin with thinking about that result.

```python
response = client.messages.create(
    model="claude-opus-5-6",
    max_tokens=16000,
    thinking={"type": "adaptive", "display": "summarized"},
    tools=tools,        # your tool definitions
    messages=messages,  # ends with a tool_result
)

for block in response.content:
    match block.type:
        case "thinking" if block.thinking:
            print(f"Thinking: {block.thinking}")
```